**`CLAUDE_CODE_DISABLE_EXPERIMENTAL_BETAS`**

`CLAUDE_CODE_DISABLE_EXPERIMENTAL_BETAS=1` drops all the beta headers from Claude Code's requests. It matters for version 2.1.347 (December 14, 2026), which added one more beta header to requests sent to Bedrock, Google Cloud and the Claude apps gateway. If a proxy refuses that header, you can either let it through the proxy or set the variable.

```
CLAUDE_CODE_DISABLE_EXPERIMENTAL_BETAS=1
```